**Halfway through attaching our Azure key to a workspace, the Claude Console asked me to accept data retention terms. Is that expected?**

It is if your Claude Platform organization has legacy zero data retention (Legacy ZDR). Such organizations take two additional actions when attaching a customer-managed encryption key (CMEK) on the Data retention page. After selecting the workspace, you select **Standard data retention**, which makes the **Encryption key** setting appear. After choosing the key and clicking **Save**, you click **Accept** on the data retention terms, which is the prompt you're seeing. Be sure of the workspace and the key before finishing, because an attached key can't be removed from the workspace or replaced.